To free space for a new root certificate, a print-on-demand shop took down one site's deployment, including its main machine. Two leftover servers now need to rejoin so that Claude can check print queues there. The developer is tempted to restore the old certificate files from backup.

In a Claude Enterprise MCP tunnel, a removed install returns by adding the cluster or adding each host, and a revoked certificate authority (CA) must not be reused.

These servers have no first host left, which adds a step. Get new tokens, then set up a Docker Compose host with the same tunnel and routes, skipping **Create a tunnel and its tokens**. After that, add the remaining hosts.

Timing still counts: if the tunnel's other CA is being replaced, wait until that procedure's last step is done.